The weekly marketing report template in the performance-report skill of Anthropic's marketing plugin is a quick-scan format with four parts. It opens with the top 3 metrics, each shown with its week-over-week change. Next comes what worked this week, in 1-2 bullet points backed by data, followed by what needs attention, also in 1-2 bullet points with data. The last part lists this week's priorities as 3-5 action items.